**Claude says it saved a script "to the scratchpad". What is that?**

*It never asked permission to write the file, and I can't find it in my repo. Should I worry?*

No, that's expected. The scratchpad is a directory Claude Code gives Claude for each session, meant for temporary files: intermediate results, helper scripts, and drafts that don't belong in your project. That's why the script isn't in your repository. Claude uses the scratchpad in place of `/tmp`, and it can create, edit, and read files there without a permission prompt, which explains the missing approval.

Not every session has one. It requires a claude.ai account sign-in rather than an API key, the Anthropic API as the provider, and `enableArtifact` not set to `false`.